# Reading the Claude Batch API price list

The Batch API accepts large volumes of requests and processes them asynchronously. In exchange, input tokens and output tokens each cost half of the standard price. Claude Sonnet 4.6, for example, is $3 input and $15 output per million tokens (MTok) at standard rates, and $1.50 and $7.50 in a batch.

Many models share a price, so the list falls into a few tiers:

| Models | Batch input / MTok | Batch output / MTok |
| --- | --- | --- |
| Claude Fable 5.1, Fable 5, Mythos 5.1, Mythos 5 | $5 | $25 |
| Claude Fable 5.2, Mythos 5.2 | $4 | $20 |
| Claude Opus 5, 4.8, 4.7, 4.6, 4.5 | $2.50 | $12.50 |
| Claude Opus 5.6, 5.5 | $2 | $10 |
| Claude Sonnet 4.6 | $1.50 | $7.50 |
| Claude Sonnet 5.6, 5.5, 5 | $1 | $5 |
| Claude Haiku 4.5 | $0.50 | $2.50 |
| Claude Haiku 5.5, prompt over 100,000 tokens | $0.25 | $1.25 |
| Claude Haiku 5.5, prompt up to 100,000 tokens | $0.05 | $0.25 |

Within the Fable, Opus and Sonnet families, the newest versions sit in a cheaper tier than some of their predecessors.

Claude Haiku 5.5 appears twice because prompt length determines its price. A prompt of exactly 100,000 tokens falls in the lower tier, and anything longer pays the higher pair. Each request is priced on its own, counting all of its input tokens.

The Mythos rows carry an access condition. Claude Mythos 5.2, 5.1 and 5 are restricted to organizations that Anthropic has verified through a program such as the Cyber Verification Program. An organization that wants them applies to whichever program covers its use case.